`(default)` is the name given to the site block of a single-site plant in the Claude for Manufacturing config profile, the plant setup file that the plugin's skills read. The profile's contract states that "One plant is still a site," so a company with a single plant still has one site block. Every skill then follows an identical read path, and if a second site is added later, nothing changes about how the first is read.